A renovation project manager has two complaints about AI chat and treats them as one: a very long planning conversation can run out of room, and a new conversation doesn't know his standing preferences. He wants "better memory" for both.

With Claude, two different mechanisms address these. Compaction handles the first. When a single conversation nears the context limit, the app has Claude summarize it, the summary replaces the earlier context, and the conversation continues, though some details may be dropped.

Written memory handles the second. Claude writes a note in one conversation, and the note is added back into context at the start of the next, which keeps important details available across multiple conversations.

To tell them apart, he can ask whether he is still in the same conversation. Extending today's planning thread is compaction's job. Carrying a preference into next week's fresh session is written memory's.